**Printing "p. 5" rather than "pp. 5–6" for a PDF citation**

A footnote that copies both page numbers from a Claude API citation would read "pp. 5–6" for a quotation that sits entirely on page 5 of the PDF. The higher number is a boundary, not a cited page, so the last page actually covered is one less than the reported end. When start is 5 and end is 6, the correct label is "p. 5". This follows from the exclusive `end_page_number`, paired with `start_page_number`, in a `page_location` citation.